A Zoom Meeting SDK JWT (JSON Web Token) payload, as described in the Zoom plugin's Meeting SDK authorization reference, contains six claims, or named fields:

| Claim | Meaning |
|---|---|
| `sdkKey` | The SDK Key |
| `mn` | Meeting number |
| `role` | 0 = participant, 1 = host |
| `iat` | Issued-at timestamp |
| `exp` | Expiration timestamp |
| `tokenExp` | Token expiration timestamp |

The Meeting SDK uses the signed token to authenticate a user who is joining a meeting.